There is no need to re-enter the AI security server's endpoint configuration, rebuild custom headers or generate a fresh signing secret after turning Inference hooks off in a Claude Enterprise organization. All three survive. This holds for pausing on the settings page by turning off **Enforce verdicts**, and equally for disabling the feature in **Data and privacy** settings by turning off **Allow for your organization**.